State websites often answer curl with a 403 error, according to the crawl instructions in the fraud-detection skill of Anthropic's healthcare plugin. For that reason, once Claude has found a state's Medicaid provider-policy index URL, it opens the page in Chrome instead of fetching it with curl. The skill's `state-policy/CRAWL.md` names the tools for this: `mcp__claude-in-chrome__navigate` together with `get_page_text`.